Tom runs the platform team at a retailer whose agents reach Claude through Amazon Bedrock. A developer asks him whether their pinned TypeScript Claude Agent SDK version can cache fixed instructions apart from per-order details.

The developer means splitting a custom `systemPrompt` into a static block and a per-request block with the `SYSTEM_PROMPT_DYNAMIC_BOUNDARY` marker. Outside the Claude API and Claude Platform on AWS, for example on Amazon Bedrock or behind an LLM gateway, that split requires Claude Code v2.1.334 or later. The same minimum applies when pre-release capabilities are off, such as after setting `CLAUDE_CODE_DISABLE_EXPERIMENTAL_BETAS=1`.

Tom checks the pin on `@anthropic-ai/claude-agent-sdk`. The TypeScript Agent SDK bundles Claude Code v2.1.334 or later from v0.3.334, so he raises the dependency to v0.3.334 or newer before the team adopts the split.